How far back should logs of Claude calls on Amazon Bedrock reach? Far enough that a team can understand its own usage and look into possible misuse. A log that covers only the past week falls short of what Anthropic advises, while a longer history satisfies the advice. The minimum that Anthropic recommends for Bedrock activity logging is a rolling window of 30 days.